**Hand-written `thread` field or SDK thread helper: who handles which failure**

Message threads, a beta feature of the Claude Messages API (header `message-threads-2026-08-12`), let later turns send only new messages plus the previous response `id`. You can set the `thread` field yourself or use the SDK thread helper.

| Failure | Setting `thread` yourself | SDK thread helper |
| --- | --- | --- |
| 404 `thread_not_found` | Remove `cache_control` breakpoints from earlier messages, send your full copy with `system` and `tools` in a new create request, and continue from the new `id`. | Sends that create request once on its own and omits the breakpoints of earlier turns. |
| A response stopped with `schema_enforcement_failed` | Leave it out of the replay. | Its replay can include that response. |
| Stream of a continue request drops before `message_stop` | Send the same continue request again. | Does not retry it. |
| 404 again right after a replay | Send the conversation without `thread`. | Does so only when configured; otherwise it replays every turn. |

The dropped-stream retry can itself be refused with `thread_already_continued` or `thread_continue_in_flight`, since the server may still have been generating or may already have saved the response. Replaying your exact copy in a create request is then safe. If the dropped request used a strict tool or a JSON output format, skip the retry and start a new thread.

The last row can mean that the API is unable to store the conversation, for instance a very large one. To let the helper go unthreaded, create it with `unsupported_request_behavior` set to `continue_unthreaded`. The option is `unsupportedRequestBehavior` in TypeScript, Java and PHP, and `UnsupportedRequestBehavior` in Go and C#. Ruby spells the value `:continue_unthreaded`, Java `CONTINUE_UNTHREADED`, and C# `ContinueUnthreaded`.